**Q: I assumed `file_id` was a top-level parameter on a Claude Messages request, next to `model`. Wrong?**

Wrong place, yes. The Messages API takes the `file_id` of a Files API upload inside a content block, and three block types accept it: `document`, `image` and `container_upload`. Pick by file type: `document` for PDFs and plain text, `image` for JPEG, PNG, GIF and WebP images, and `container_upload` for datasets and other files going to the code execution tool. An uploaded photo, for example, goes in the message's `content` list like this:

```json
{
  "type": "image",
  "source": {
    "type": "file",
    "file_id": "file_011CPMxVD3fHLUhvTqtsQA5w"
  }
}
```

The value of `file_id` is the `id` from the upload response.